A Claude user who wants to ask about Korean law, examine documents from a case, or look through their own cases during a conversation can add the SuperLawyer plugin from the Claude marketplace. Law&Company, written 로앤컴퍼니 in Korean, is its builder. Use of the plugin carries one stated condition, which is that the user must have a SuperLawyer account.